For a list of Claude Managed Agents primitives and limits drawn from the live docs, scheduled deployments among them, the anthropics/launch-your-agent repository had `cma-primitives.md` as of 2026-06-15. At that date the repository's main Claude Code skill was a four-phase SKILL.md supported by reference files: interview, cma-api, examples-bank, overview-template plus overview.css, and a build-sheet example. The SKILL.md and its references/ folder sat together in the launch-your-agent skill's directory:

```
.claude/skills/launch-your-agent/
```